Writing the actual words of the ideal support interaction is a tip from Anthropic's customer support agent guide for Claude. The guide's own car insurance example describes each turn in summary form, such as Claude warmly greeting the customer. For a real use case, a team might find it useful to write out what the customer and Claude would actually say. Doing so gives a sense of three qualities wanted from Claude: the ideal tone, the response length and the level of detail.